**Access Transparency is active in our production workspace. Can I assume our other workspaces are recorded too?**

Only if it was enabled for the whole organization. Access Transparency, the Claude Platform record of human views of your data by Anthropic personnel, can be on at two different scopes.

When Anthropic enables it at the organization level, all workspaces are covered. When it is on for just some workspaces, the remaining ones get no records. So if production is the only workspace where it turned on, a staging workspace would produce no `anthropic_access` activities in the Compliance API Activity Feed. To cover every workspace, ask your Anthropic account representative to enable Access Transparency for the organization.